**How are multi-value parameters written?**

*First week with the Claude Enterprise Analytics API. Parameter names like `products[]` end in square brackets. Am I supposed to put my values between those brackets?*

The brackets stay empty, because they are part of the parameter's name. They mark a list parameter, and you supply a list by writing the parameter once for every value. A query string covering both chat and Claude Code looks like this:

```
products[]=chat&products[]=claude_code
```

Two values mean two occurrences of `products[]`, and a third value would add a third occurrence. The same bracket notation applies to the API's other list parameters, such as `group_by[]` on the cost and usage endpoints.